A hosted MCP (Model Context Protocol) server that uses OAuth isn't usable in Claude Code the moment you add it, since it still waits for a browser sign-in. Adding it needs no special command. For Sentry, the usual hosted-server form works:

```bash
claude mcp add --transport http sentry https://mcp.sentry.dev/mcp
claude mcp list
```

Until you sign in, the second command reports the server's status as `! Needs authentication`, which is the normal result at this stage.